Some values, such as hex color codes, are poor labels in a list where the user picks several entries. For MCP (Model Context Protocol) elicitation, SEP-1330 (created 2025-08-11) paired every value (`const`) with a display name (`title`) inside the `items` of a `type: "array"` schema:

```typescript
items: {
  oneOf: Array<{ const: string; title: string }>;
};
```

The top-level `title`, `description`, `minItems` and `maxItems` fields are optional. This TypeScript type is called `TitledMultiSelectEnumSchema`. One discrepancy exists within the proposal: the type says `oneOf`, while its titled multi-select JSON example says `anyOf`. Authoritative requirements are in the current MCP specification, because the SEP omits changes made after finalization.